**Q: I've shipped a few React Native apps, but this is my first with the Zoom Video SDK. My understanding is that the token for joining a session gets signed on my server. Do I have that right?**

That matches the guidance in the video-sdk skill of the Zoom plugin, a partner-built Claude plugin in Anthropic's knowledge-work-plugins repository. According to the skill, a React Native Zoom Video SDK app joins a session with `joinSession(joinConfig)`, using a JWT token signed by the backend. The skill words the step as "Join session using backend-signed JWT token." In its recommended flow, joining is the third step, after the SDK is initialized and the event listeners are registered.